"Do I need the oversized-page fallback on all five of our fetchers?" asks a developer at a farm-machinery manufacturer. The company's sync tool pulls activity records, chats, files, cloud session transcripts and transcripts from employees' own computers.

Only one fetcher needs it. In the Compliance API on Claude Platform, the error code `transcript_page_read_limit_exceeded` is returned by a single endpoint:

```text
GET /v1/compliance/apps/sessions/local/{session_id}/messages
```

That endpoint reads the messages of a local session, meaning one that ran on a user's machine, and it can return the error for a page of a very large session. The transcript endpoint for remote (cloud) sessions, `GET /v1/compliance/apps/sessions/remote/{session_id}/messages`, does not return it, and neither does any other endpoint. The developer puts the fallback in the local transcript fetcher and triggers it on a 400 whose `error.details.error_code` matches, without retrying the failed request.